`ISettingService` is the service in the Zoom Windows Meeting SDK that leads to settings, according to the singleton hierarchy guide in the partner-built Zoom plugin in Anthropic's knowledge-work-plugins repository. The SDK follows a service locator pattern, in which a developer navigates from a root service to a feature instead of constructing objects. From `ISettingService`, the guide lists four getters, one per settings group: `GetAudioSettings()`, `GetVideoSettings()`, `GetRecordingSettings()` and `GetShareSettings()`.

```
Audio settings       ISettingService → GetAudioSettings()
Video settings       ISettingService → GetVideoSettings()
Recording settings   ISettingService → GetRecordingSettings()
Share settings       ISettingService → GetShareSettings()
```